Does it matter for the model ID whether Anthropic or Google manages the service? For Claude Sonnet 5.6 it does not. A customer on the Google managed version of Claude Models on Google Cloud, a customer on the Anthropic managed version, and a developer calling the Claude API all name the model with one value, which is `claude-sonnet-5-6`.